Both Claude Tag API budgets, the one for reads (`GET`) and the one for changes (`POST` and `DELETE`), belong to the organization and not to an individual key. Every API key that the organization holds draws on the same two budgets. They are also kept apart from the organization's other Admin API rate limits. This applies to the beta API for managing Claude Tag in Slack, which is offered to Claude Enterprise organizations only.